**Q: Did MCP invent its own auth scheme, or which RFCs should I read?**

The Model Context Protocol (MCP) authorization specification, version 2026-07-28, reuses existing standards. It implements a selected subset of their features to stay secure and interoperable while remaining simple:

- OAuth 2.1 (draft-ietf-oauth-v2-1-13)
- OAuth 2.0 Bearer Token Usage (RFC 6750)
- OAuth 2.0 Authorization Server Metadata (RFC 8414)
- OAuth 2.0 Dynamic Client Registration Protocol (RFC 7591), deprecated in MCP
- Resource Indicators for OAuth 2.0 (RFC 8707)
- OAuth 2.0 Protected Resource Metadata (RFC 9728)
- OAuth 2.0 Authorization Server Issuer Identification (RFC 9207)
- OAuth Client ID Metadata Documents (draft-ietf-oauth-client-id-metadata-document-00)
- OpenID Connect Discovery 1.0
- OpenID Connect Dynamic Client Registration 1.0

Because only a subset is used, don't assume every feature of these standards applies to MCP.